User feedback on a draft skill can be short or irritated. Claude's job even then is to understand the task and the reason behind the user's words, and to carry that understanding into the skill's instructions. Each request the skill makes of the model should come with its reasoning. The justification offered is a claim about today's LLMs: that they are smart, have good theory of mind and, with a good harness, can do more than follow rote instructions. Both the claim and the guidance belong to Anthropic's skill-creator skill (claude-plugins-official repository), under the principle "Explain the why."